On the dashboard for her e-commerce assistant, Mei's proudest figure shows how often each customer message reaches the right specialist. She plans to use it to judge a proposed one-agent design against the current one.

Anthropic's single-agent-loop-kit advises against that. Its Baseline step describes a routing-accuracy eval as one that asks whether the right subagent got picked, and says to leave it as it is while there is a router. It should not be used to compare designs, because "a single loop has no route to grade." Once the router is gone, no subagent is being picked, so the figure has no counterpart in the new design.

Mei can keep the routing check untouched while her router exists. For the comparison, the step points her to end-to-end task completion: whether the request actually got done.